A junior analyst at a research shop has finished forecasting a company's next five years and now has to say what the shares are worth. She wants Claude to follow a defined procedure and not rest the answer on a single number from one method.

The procedure is Task 3 (Valuation Analysis) of the initiating-coverage skill, part of the equity-research vertical plugin in Anthropic's GitHub repository anthropics/financial-services. Its stated purpose is a comprehensive valuation using three approaches: discounted cash flow (DCF), comparable companies and precedent transactions. The step-by-step instructions are in this file:

```
plugins/vertical-plugins/equity-research/skills/initiating-coverage/references/task3-valuation.md
```

She needs the financial model from Task 2 in place first. The repository's README also states that its agents draft analyst work product for review by a qualified professional and that nothing in it is investment advice.